High quality private tutoring for children at home and differentiated instruction in the classroom form the mission that one Claude customer applies to everything it does, AI included. Its founder said the goal with AI is no different from the company's goal elsewhere, and he described AI as simply a tool for achieving it. That founder is Tim Novikoff of Super Teacher, the elementary-school AI tutoring platform profiled in an Anthropic case study.